A sales trainer built a deck and a short animation with Claude, but her company presents from PowerPoint and posts videos to an internal channel. She needs the work in files her coworkers already open.

Claude Artifacts, Anthropic's feature for making content such as decks, docs and animations through a conversation, supports export. Artifacts can be downloaded into common file types, including PowerPoint, Google Slides, PDF, MP4 and HTML, and Anthropic notes that there are more. PowerPoint is the format her company presents from, and MP4 is the video format on that list.

Downloading is one route, and passing the work on is another. Visuals, slides, dashboards and animations can be sent to tools a user already uses, so she can keep working on them there instead of only in Claude.